**Comparing the Parts of the Meta Ads by Markifact Plugin**

The Meta Ads by Markifact plugin in the Claude marketplace includes three items. One carries the name Markifact and connects to api.markifact.com. The remaining two, getting-started and meta-ads, each come with a description of what they do and when to use them, and those descriptions point in different directions.

| | getting-started | meta-ads |
|---|---|---|
| Subject | How to use the Markifact plugin | Meta Ads (Facebook and Instagram ads), worked on through Markifact |
| What it covers | Discovering and running marketing operations, selecting connections and accounts, working with files | Reports, account audits, creative fatigue and wasted spend reviews, audiences, lead forms, changes to campaigns |
| When to use it | For onboarding, or for guidance on the plugin's workflow | For tasks on the Facebook and Instagram ads themselves |

The difference is between learning the tool and applying it. The getting-started component teaches the plugin's own workflow, so it suits someone who does not yet know how to find a marketing operation or how to pick the right connection and account. The meta-ads component deals with the advertising itself. A person who wants an audit of an ad account, a review of wasted spend or work on a lead form has a task that falls within its stated uses.

The two also differ in scope of wording. The description of getting-started speaks of marketing operations in general, while the description of meta-ads names Facebook and Instagram ads specifically.